**Old habit from my own chat code: when history gets big, I overwrite turns 1 through 30 with a recap and carry on. What's the equivalent edit on a Claude API message thread?**

No such edit exists. Message threads (beta, header `message-threads-2026-08-12`) keep the conversation on the server for a short time, and a thread is append-only: each continue request adds new messages, and earlier turns can't be replaced with a summary.

Compacting means starting a new thread from a summary. That summary can come from either of two places. Your code can write it and send it in a new create request (`"thread": {"type": "create"}`). Alternatively, the API can write it when the conversation reaches a token threshold, on the platforms that offer this for threads.